**`anthropic_compliance_settings` (Anthropic Terraform provider)**

`anthropic_compliance_settings` is a data source in the Anthropic Terraform provider, whose code is kept in the GitHub repository anthropics/terraform-provider-anthropic. Its reference page describes it in one line: "Whether the Compliance API is turned on for the organization." The provider that contains it manages an Anthropic organization and Claude Managed Agents resources as code. It is public beta, pre-release software, and Anthropic warns that breaking changes may require updates to a configuration as development continues.